# Four Helm mistakes when swapping an MCP tunnel's self-supplied CA

These errors concern Claude Enterprise MCP tunnels on Kubernetes whose Helm values set `caSecret`, meaning that you supplied a certificate authority (CA) and its key. Commands assume an install named `mcp-tunnel`; use your install's name if it differs.

**Reusing the Secret name.** The new `ca.crt` and `ca.key` go into a Secret with a new name, in every cluster. With the example name `tunnel-ca-2`, run this from the directory that holds the files:

```bash
kubectl -n mcp-tunnel create secret generic tunnel-ca-2 \
  --from-file=ca.crt --from-file=ca.key
```

Note the current value of `certificates.caSecret` first, then change it to the new name.

**Upgrading without forcing setup.** To run setup and issue a certificate from the new CA, pass `setup.force=true`, and stay on the chart version and digest in your records:

```bash
helm upgrade mcp-tunnel \
  oci://us-docker.pkg.dev/anthropic-public-registry/charts/tunnel:<chart-version>@<chart-digest> \
  -n mcp-tunnel \
  -f values.yaml \
  --set setup.force=true
```

The Argo CD equivalent is a single full sync with `setup.skip: false`, after which the value returns to `true`.

**Losing the old name on a retry.** If `openssl verify` doesn't print `OK` for the stored certificate, you revoke nothing, fix any setup error and repeat the issuing step. By then `certificates.caSecret` holds a new name, so don't copy it over the old one in your records.

**Treating `helm rollback` as the undo.** The upgrade puts the new certificate in service, and a rollback doesn't reverse that. The supported way back needs an old CA that is active with more than 90 days left: restore the old Secret name, run setup again, and redo the check and restart with the old `ca.crt` before anyone revokes the new CA. Keep the old CA, revoke the unused certificate and delete the new Secret.